**Listed is not the same as confirmed (Claude Managed Agents)**

Code that scans a session's events for its own approval can be misled by presence alone. The output of `events.list()` in Claude Managed Agents may include a `user.tool_confirmation` that shouldn't be counted as a confirmation. Add a second condition to the lookup, so that matching the custom tool call is not enough: accept the event only when it also has a `processed_at`.